**Putting a number on Claude's reasoning**

Reasoning isn't exempt from token use: when Claude reasons about a request, that work takes tokens. A developer who maintains a code-review tool on the Claude API and wonders how many doesn't need to guess, because the amount is countable. The feature in question is adaptive thinking, and the cookbook entry that demonstrates the count is "Work with thinking blocks."